**`off reason=anthropic` and `off reason=set_by_server`**

`off reason=anthropic` or `off reason=set_by_server` can end the `auto mode server check` line in a Claude Code self-hosted runner's log. That line, which needs v2.1.341 or later on the runner and in the session, reports whether auto mode's server-side classifier review reached the session. Claude Tag sessions can go without the review and show either value if Anthropic hasn't turned it on for them. In that case, leave your setup as it is. Self-hosted environments are in public beta on Team and Enterprise plans.